**Starting a contact picker that renders in chat**

Building a small picker widget for an MCP server begins with the dependencies:

```bash
npm install @modelcontextprotocol/sdk @modelcontextprotocol/ext-apps zod express
```

The widget's markup and script go in `widgets/picker.html`. Server code goes in `src/server.ts`, where two registrations are made: `registerAppTool` for the tool and `registerAppResource` for the HTML served under a `ui://` URI. Both functions are imported as shown below. This layout is the minimal picker scaffold of the `build-mcp-app` skill in the `mcp-server-dev` plugin.

```typescript
import { registerAppTool, registerAppResource, RESOURCE_MIME_TYPE }
  from "@modelcontextprotocol/ext-apps/server";
```